A county engineer has two tasks before a board meeting: identify the large properties near land that floods, and summarize recent bridge checks. GIS Cloud's listing in the Claude marketplace shows an example prompt for each. The analysis example reads:

```
Find every parcel within 200 meters of the flood zone, then list the ten largest by area.
```

The end-to-end example, presented as a single ask, reads:

```
Map last month's bridge inspections, flag anything rated poor, and generate a PDF report with the inspector photos and notes.
```

The first pairs a distance condition with a ranking by area. The second chains mapping, flagging and reporting in one request. Both rest on abilities that the GIS Cloud MCP server gives Claude: running spatial analysis, creating maps and generating PDF reports.